Events in Claude Managed Agents, as the launch-your-agent skill maps them, cover four kinds of interaction with a session: kickoff, steering, interrupts and confirmations. They are sent with the call below and watched through an SSE stream.

```
POST /sessions/:id/events
```

In the build kit they land in `kickoff.json` and the watch part of `LAUNCH.md`. Events get no card on the skill's overview page, `agent-overview.html`, since the live view stays in the Console.